**Q: Is there anything ready-made in Claude Cowork for HR-type work? I'd rather not start from a blank prompt.**

Yes, the Human Resources plugin for Claude Cowork is built for people operations. It covers recruiting, onboarding, performance reviews, compensation analysis and policy guidance. The plugin includes skills that you run with a slash command. One is `/performance-review`, which structures a review with self-assessment, manager template and calibration prep. Another is `/people-report`, which generates headcount, attrition, diversity or org health reports. If your admin manages plugins, the Human Resources plugin may not be available to you yet. For drafting performance reviews, a plain prompt in Cowork still works without it.